An internal dashboard for a running-coach app estimates input size by adding up every message in a conversation. For athletes with months of chat, the estimate runs well above the usage that the Messages API reports for Claude Opus 5.5, and the gap grows with each daily note like "Today is a rest day."

These notes are turn-scoped system messages, sent with `clear_at: "next_user_message"` under the beta header `mid-conversation-system-clear-at-2026-08-21`. A note renders, meaning the model receives its text, only until a later user message exists. From then on it is cleared: it remains in `messages`, but contributes zero input tokens to the response's usage and zero to a token count. Counting tracks what renders. The dashboard should rely on a token count or the reported usage, or skip cleared notes in its sum. The cleared notes themselves must still be resent verbatim.